Two editors share one agent session in a yearbook-layout app, each from a separate laptop. To let each see what the other sent, the developer is sketching a relay server of his own.

Claude Managed Agents covers most of this on the event stream, `GET /v1/sessions/{id}/events/stream`, which echoes back the events that clients send: `user.message`, `user.interrupt`, `user.tool_confirmation`, `user.tool_result`, `user.custom_tool_result` and `user.define_outcome`. The shared view can be drawn from those echoes.

Two cases produce no echo. A `user.tool_confirmation` does not appear if the call that it targets closed first. A `user.interrupt` sent while the session is paused at its budget is accepted and ignored, and it never appears. The interface should not leave an approval or a stop click marked as pending forever while it waits for an echo in either case.